A user with an open position can start a candidate search in several ways: by describing the position they are hiring for, by pasting in a job description, or by asking who is out there or available for the role. Each of these is a stated trigger for the same skill in Lusha Talent Sourcing, a plugin in the Claude marketplace on claude.com. That skill, which sources talent for the opening, is named source-movable-talent.